Commits, pull requests and cost per commit are examples of productivity signals that can be connected to Claude Code usage data. Making that connection is how a team shows the return on its investment in Claude Code on Google Cloud, in the approach taught by an on-demand technical webinar on claude.com. The session that teaches it is titled "How to control costs and show ROI for Claude Code on Google Cloud".